# Porting guide: emptying agent fields in each SDK language

Teams moving Claude Managed Agents (beta) code between SDKs need each language's way to send null, because null is how an agent update clears a field.

**Text fields.** An update overwrites `name`, `description`, `system` and `model` with whatever value it carries. Only `system` (the system prompt, spelled `system_` in Ruby) and `description` can be cleared. Every agent must have a `name` and a `model`, so neither can be emptied.

| SDK | Clear `system` or `description` | Clear `tools` |
| --- | --- | --- |
| Python | `None` | `None` |
| Ruby | `nil` | `nil` |
| Java | `Optional.empty()` | `Optional.empty()` |
| Go | `param.Null[string]()` | `param.NullSlice[[]anthropic.BetaAgentUpdateParamsToolUnion]()` |
| Rust | `Nullable::Null` | `Nullable::Null` |

PHP takes another route and passes the nulls as extra body parameters on the update request:

```php
// system prompt and description
requestOptions: ['extraBodyParams' => ['system' => null, 'description' => null]]

// tools
requestOptions: ['extraBodyParams' => ['tools' => null]]
```

**Array fields.** For `tools`, `mcp_servers` and `skills`, the array in the request takes the place of the stored array, with no merging of entries. An empty array clears such a field just as null does.

One point deserves a check after any port. Each custom tool has a `permission_policy` (`permissionPolicy` in Java and PHP, `PermissionPolicy` in C# and Go). If an update to an agent or a session leaves that field off a custom tool, the policy returns to `always_allow`. Code that reads the tools and sends them back should be inspected to confirm that the outgoing request still contains the field.

On Amazon Bedrock, some agent behavior works differently.